**Enterprise org with custom roles here. We enabled Auto-review for Claude Science sessions, yet members still can't use it. Why?**

With custom roles, the organization-level setting is only the first step. You also need to turn on **Auto-review** under **Claude Science in Claude** for each role that needs it; custom roles are at claude.ai/admin-settings/roles. Each member then turns on auto-review for themselves.

Availability may also be the reason, since auto-review isn't available to every Enterprise organization yet. Members without access can still run the Reviewer on demand to check Claude's claims and figures against the code and its output. Auto-review draws down usage faster for members who turn it on and can increase your organization's spend.